Out of curiosity, the author of a board-game rules helper asks a colleague how Claude Platform retains data for the new part of his app. That part sends Messages API requests to `claude-sonnet-5-6` with a publisher's remote rulebook tool server attached. He has seen the abbreviation ZDR beside other features and assumes that it covers this one as well.

It does not. The feature he is using is the MCP connector, which links the Messages API to remote Model Context Protocol (MCP) servers without a separate MCP client. ZDR stands for zero data retention, and the MCP connector is not eligible for it. Data for this feature is retained according to standard policy.

The connector is in beta, and he recognizes it in his code by the `mcp_servers` array and the matching `mcp_toolset` entry in `tools`.